**Worked example: reading one Security posture activity from the Compliance API Activity Feed**

The Activity Feed records changes to attestations, an organization's recorded positions on security controls, from the Security posture page. Here is one such activity:

```json
{
  "id": "activity_01Hq7ZtYc4Vb2NmKx8RsPd3W",
  "type": "org_security_control_attestation_updated",
  "created_at": "2026-10-20T15:04:00.220114Z",
  "organization_id": "org_01JuY4bkwkH1x4PodBJaWmh2",
  "organization_uuid": "91012d09-e48b-438e-a489-1bebfd8fa6f9",
  "actor": {
    "type": "user_actor",
    "email_address": "priya@example.com",
    "user_id": "user_01WxYzAbCdEfGhJkMnPqRsTu",
    "ip_address": "192.0.2.34",
    "user_agent": "Mozilla/5.0..."
  },
  "control": "directory_sync_enabled",
  "action": "attested",
  "status": "accepted_risk"
}
```

Start with `actor`. Its type is `user_actor`, so a person made the change; an automatic ending would show `system_actor`.

Next, `control` is `directory_sync_enabled`, an opaque identifier for the security control involved. The `action` is `attested`, which means the control had no attestation before. The other documented actions are `changed` (saved again with another value), `renewed` (saved again with the same value), `cleared` (a person cleared it), and `lapsed` (ended automatically).

The `status` of `accepted_risk` corresponds to Accepted risk. It could also have been `completed` for Completed, or `control_failed` for attested as Failed. On an information-only control, Reviewed is recorded as `completed`. A cleared attestation has no `status`.

This activity type adds five string fields, and only three appear here. Both omissions have an explanation. `previous_status` holds the value before the change and is absent whenever `action` is `attested`. `review_date` holds the UTC day, as an ISO 8601 date, on which the attestation is due to end. It is absent when the attestation was cleared or saved with no end date, so this one was saved without an end date.